# Runbook: adding Anthropic SDKs to a multi-language repository

Use this runbook when several services in different languages all need to call Claude. Anthropic's client SDKs include streaming, retries and error handling, so install the official package in each service. SDKs exist for many popular languages, among them Python, TypeScript, C#, Go, Java, PHP, Ruby and Rust; the Rust SDK is in beta.

**Step 1: add the dependency.**

```bash
# Python, from PyPI
pip install anthropic
# TypeScript, from npm
npm install @anthropic-ai/sdk
# C#, from NuGet
dotnet add package Anthropic
# Go
go get github.com/anthropics/anthropic-sdk-go/v2
# PHP, from Packagist
composer require "anthropic-ai/sdk" "guzzlehttp/guzzle:^7"
# Ruby, from RubyGems
bundle add anthropic
```

Java services pull the artifact from Maven Central with a dependency line:

```kotlin
implementation("com.anthropic:anthropic-java:3.27.0")
```

Check two details while you are there. The Go path ends in `/v2`, and the PHP command names Guzzle 7 alongside the SDK.

**Step 2: construct the client,** the object through which the service sends requests to Claude.

| Service language | Client expression |
| --- | --- |
| Python | `anthropic.Anthropic()` |
| TypeScript | `new Anthropic()` |
| C# | `new AnthropicClient()` |
| Go | `anthropic.NewClient()` |
| Java | `AnthropicOkHttpClient.fromEnv()` |
| PHP | `new Client()` |
| Ruby | `Anthropic::Client.new` |

**Step 3: confirm the imports.** PHP's short class name comes from `use Anthropic\Client;`. Java imports `com.anthropic.client.okhttp.AnthropicOkHttpClient`, TypeScript uses `import Anthropic from "@anthropic-ai/sdk";`, and C# begins with `using Anthropic;`.